**Q: Our launcher app sets a `sigv4` block in Claude Code's sandbox credentials and only configures one request type. Why are all three denied now?**

Because the block came from parent settings, the settings an app passes when it starts Claude Code. Claude Code forwards a parent-supplied `sigv4` block in `sandbox.credentials` on a restriction-only basis, retaining `deny` values and discarding everything else. Merely defining the block has an effect as well: as soon as a parent includes a `sigv4` block of any kind, the three request forms `streaming`, `presigned`, and `sigv4a` are all pinned to `deny`. Configuring just one of them from the host app therefore denies the full set.